After twenty years in nursing, a man who recently began learning to program wonders whether a career changer who speaks English as a second language will be treated as an outsider at Anthropic's conference. The Code with Claude Code of Conduct names his concerns directly. It commits to a harassment-free, inclusive experience regardless of native language, technology choices or professional background, and career stage or level of experience. The same commitment covers gender, gender identity or expression, age, sexual orientation, disability or accessibility needs, physical appearance or body size, race, ethnicity, national origin, religion or lack thereof, and any other personal characteristic. The document states, "We do not tolerate harassment in any form." It also rules out sexual language and imagery in every conference context, which includes talks, workshops, social events and the online channels associated with Code with Claude.